**The `logging` capability in MCP**

The `logging` capability is the declaration that a Model Context Protocol (MCP) server MUST make if it emits log message notifications. It appears as a key inside the `capabilities` object, and its value is an empty object:

```json
{
  "capabilities": {
    "logging": {}
  }
}
```

The capability belongs to the MCP Logging feature, which is deprecated as of protocol version `2026-07-28`; new implementations SHOULD NOT adopt it.